**Comparing the Two Components of Microsoft Ads by Markifact**

Three items ship in the Microsoft Ads by Markifact plugin for Claude. One is a connector named Markifact, which connects to api.markifact.com. The other two are components named getting-started and microsoft-ads, and they serve different purposes.

| | getting-started | microsoft-ads |
|---|---|---|
| Subject | The Markifact plugin itself | Microsoft Advertising (Bing Ads), reached through Markifact |
| Purpose | Learning how to use the plugin | Working with Microsoft Advertising |
| What it covers | Discovering and running marketing operations, selecting connections and accounts, working with files | Reports, account audits, search terms and negatives, keyword research, Google Ads imports, recommendations |
| When to use it | Onboarding, or when guidance on the plugin's workflow is needed | When the task concerns Microsoft Ads |

The difference lies in what each component is about. The getting-started component explains the tool. Someone who has just added the plugin and does not yet know how to pick a connection or an account, or how files fit in, is the person it is written for.

The microsoft-ads component is about the advertising. Its listed uses include producing Microsoft Ads reports, auditing an account, going through search terms and negatives, researching keywords, importing from Google Ads and handling recommendations. Those uses are examples from its description and should not be read as a complete inventory.

A question about how the Markifact plugin operates belongs with getting-started, and a question about a Bing Ads account belongs with microsoft-ads. Both components come in the same plugin as the Markifact connector.